When a web app enters a Zoom Video SDK session partway through, other people may already be present, and the app should render them once it has joined. This advice comes from the Zoom plugin, a partner-built Claude plugin for planning, building and debugging Zoom integrations, published in Anthropic's knowledge-work-plugins repository. It appears among the practical rules of the plugin's Video SDK for Web document called "Singleton Hierarchy: Navigation Guide", under the heading "Render Existing Participants on Mid-Session Join".